**Table styling in Claude for Manufacturing artifacts?**

Keep it light. The plugin's artifact style guide gives three rules for tables on its HTML pages. Rows are separated by hairline dividers rather than a heavy grid. Numbers and identifiers, such as quantities, part numbers and work order numbers, are right-aligned and set in `--font-mono`, the monospace font token. Finally, the table is wrapped in a `.table-scroll` element, as in the guide's own markup:

```html
<div class="table-scroll">
  <table>
```

That wrapping fits the guide's layout rule that wide tables get their own `overflow-x: auto` wrapper, so the page never scrolls sideways.